**Q: First chatbot project for me. When people say "guardrails" for a Claude customer service bot, what exactly are they guarding against? Is the model unsafe without them?**

Guardrails are the protective steps that you add around what goes into and comes out of the chatbot. They target three kinds of risk, which matter in any deployment and especially in customer service: misuse, out-of-scope queries and inappropriate responses.

As for your second question, Anthropic's customer support agent guide, whose example bot runs on `claude-opus-5-6`, describes Claude as inherently resilient to such scenarios. The recommended guardrails, such as input validation, citations and a competitor mention filter, are additional steps that strengthen the chatbot further. Preventing those three risks remains important when you deploy.